**Having PR Steward start even in Manual repositories**

An Owner or Claude Ship admin can set a repository to **Manual** for PR Steward, Claude Code's agent for GitHub pull requests. You can still have PR Steward begin on every eligible pull request you open, in those repositories as well as others. The personal setting that does this is on claude.ai: open **Settings > Code**, find **PR Steward**, and choose **Act on its own**.